Trimming or rewording old messages went unchecked on Claude Haiku 4.5, yet the same habit has consequences on Claude Haiku 5.5. An edited history observed there on 2026-10-14 had three outcomes, chosen by `prefix_mismatch_behavior`. Leaving the field unset recorded a `thinking_mismatch_allowed` entry, `"drop_block"` removed the affected `thinking` block as `prefix_binding_mismatch`, and `"error"` rejected the request with a 400. The cause is a Claude API verification that only the newer of the two Haiku models performs, known as the prefix check.